# Glossary: terms you meet when steering the SDK tool runner

The tool runner is a beta helper in the Claude API SDKs that runs tools when Claude calls them and manages the conversation. These terms describe what you can alter while it loops.

**Mid-loop change.** An adjustment made between turns. The output token limit can be changed. Appending messages, retrying a turn, and editing a tool result before it's first sent depend on which SDK you use. History is shortened by compacting it.

**Compaction.** The way to shorten a long conversation. The runner supports two kinds, and a single runner should use only one.

**Compaction at a token threshold.** The API summarizes the conversation when it reaches a threshold that you can set, and the runner sends that summary back on later requests, so work continues past the context window. It takes a `compact_20260112` entry in the `edits` array of `context_management`, plus the `compact-2026-01-12` beta at runner creation. The runner won't add that beta for you.

**Compaction on demand.** You choose the moment. It's unavailable while `context_management` contains a `compact_20260112` entry.

**Message thread.** The runner's default wherever threads are available. On a thread, the system prompt, the tools, and the fixed parameters can't be edited. A runner created without a thread doesn't have that limit.

**Preserved thinking.** A property of some models, and an independent reason to leave sent content alone. On those models, editing the system prompt, the tools, or an earlier message invalidates the thinking blocks that follow the edit. The next request can get a 400 error, including when you never asked for thinking. Creating the runner without a thread removes only the thread limit, so this risk remains.